Perturbation is one of three pillars of scientific work in the Intuition Pumps framework, part of the scientific-problem-selection skill in Anthropic's Bio-Research plugin. It has two dimensions. Perturbation Logic means novel ways to manipulate biological systems, with the use of CRISPR for deep mutational scanning as the example. Perturbation Technology means new tools for manipulation, such as developing base editors or creating whole-genome CRISPR libraries.